The `client_id` setting sits under `agent_identity.wag`, where a self-hosted Claude Managed Agents server is configured for workload authorization grants (WAG, in beta). Not every release has it. A release that lacks `client_id` under `agent_identity.wag` can't start when `client_id` is set. Before a rollback, compare your configuration with what the target release accepts, because this single setting is enough to block it.